A network administrator blocked the Claude Office add-in on one shared folder, yet it still runs for users who open files through a mapped drive, and it stopped on a similarly named archive folder.

A `file_path` identifier in `access_policies` matches the open document's path or URL as Office reports it, with only three normalizations: ASCII letters are case-folded, `\` and `/` count as the same separator in Windows paths, and a `file:` URL is read as the path it names.

Aliases aren't resolved, so each mapped drive letter, DFS namespace or other server name needs its own identifier. Prefixes should end with a separator, since `//fileserver/restricted` also matches `//fileserver/restricted-archive/`:

```json
{ "type": "file_path", "startsWith": "//fileserver/restricted/" }
```

SharePoint and OneDrive report percent-encoded URLs, so those prefixes must be encoded the same way (`%20` for a space). Non-ASCII characters must match exactly.